Wen, who coordinates volunteers for a food bank, needs to resend a Claude conversation about shift scheduling. She has lost the message containing the link and isn't sure when she first sent it out, or whether she ever did.

The Shared chats modal in Claude answers both questions. Wen opens Settings > Privacy, goes to the Your data section, and clicks "Manage" next to Shared chats. The modal lists three things for every shared chat: the title, the date shared, and the link. She can scan the titles for the scheduling conversation, check its date, and access it through the link.

If she has no shared chat snapshots at all, the modal shows "No shared content found." instead of a list. A snapshot is the copy of a conversation that Claude creates for sharing by link.